The manager of a yoga studio keeps bookings in an app that appears nowhere in a skill's list of tools. She asks whether the skill can use it at all.

In Anthropic's Small Business plugin, an unlisted tool is not ruled out. The connector map, which lists the required and optional outside tools for each skill, calls those lists "the tested paths, not a wall." When an owner wants a skill to use a tool that is not listed for it, the `smb-router` skill, which matches requests to skills, routes to `build-connector` first. That skill checks the connector directory and then connects through Zapier. Once the connection exists, the tool joins the skill like any other optional connector, and the same approval gates apply to it. The plugin's skills pause before acting, so nothing sends, posts or gets paid without the owner's say-so.